**New to Claude Code here. People keep mentioning hooks. What are they, and do they have to be shell scripts?**

A hook is something you supply that Claude Code runs at a fixed point in Claude's loop. Those points include just before a tool call, just after one, the moment Claude tries to stop, and the start of a session, among others.

Shell commands are the most common kind, but there are four options:

- A shell command
- A POST request to an HTTP endpoint
- A call to a tool on one of your MCP servers
- A `prompt` or `agent` hook, where a model makes the decision

The last kind relies on a model's judgment, so choose one of the first three when the hook has to enforce a rule.